**Rank the platforms by how many Claude models can compact old turns and retain recent ones. Numbers only, please.**

Here are the model counts for keep-tail compaction, which summarizes older turns and resends the recent ones verbatim after the summary block. It is in beta on the Messages API on all of these platforms and requires the beta `compact-2026-09-04`.

| Platform | Models listed |
| --- | --- |
| Claude API | 18 |
| Claude Models on Google Cloud (Google managed) | 17 |
| Microsoft Foundry (hosted on Anthropic) | 17 |
| Amazon Bedrock (bedrock-runtime) | 16 |
| Claude Platform on AWS | 14 |
| Amazon Bedrock | 11 |
| Microsoft Foundry (hosted on Azure) | 7 |

The shorter lists do not always nest inside the longer ones. Azure-hosted Foundry has Claude Sonnet 5.6, for example, while plain Amazon Bedrock does not.